Before registering the Google issuer with Anthropic or binding service accounts, check which Claude offering the application uses. Those steps belong to Workload Identity Federation (WIF) for Google Cloud, which exchanges a Google identity token for short-lived Claude API access. One group of users has no need for them and authenticates with Google Cloud credentials instead: those on Claude Models on Google Cloud (Anthropic managed).